**Comparison: two groups of actions in the Zoho WorkDrive MCP connector**

The Zoho WorkDrive MCP connector, found in the Claude marketplace under the name Zoho WorkDrive, exists so that an AI assistant can manage files and folders through natural language. Its marketplace listing describes what it can do in two separate statements, and only the second one has a condition attached.

| | First group | Second group |
|---|---|---|
| Actions | search, access, organize, upload, manage | create, update, move, share |
| Number of actions named | five | four |
| Objects | files and folders | files and folders |
| Qualifier in the listing | "across WorkDrive" | "With the required permissions" |

The first group is stated together with its scope. Searching, accessing, organizing, uploading and managing apply to files and folders across WorkDrive.

The second group is stated together with a prerequisite. Creating, updating, moving and sharing files and folders are things the connector can do provided that it has the required permissions. A summary that says only "the connector can share files" drops that condition and overstates the listing's claim. The accurate version is that the Zoho WorkDrive MCP connector can share files and folders, as it can create, update and move them, when the required permissions are in place.